After installing a new Claude Desktop release's remote server and Claude Code on a Linux SSH host, an administrator may want to delete the earlier versions straight away. That cleanup has to wait. Devices still on the previous release depend on the older copies for their SSH remote sessions, and processes started earlier may still be running from them. Removal is appropriate only once all devices have updated and no process runs from the old files. Until then, leave those versions in the preinstall folder, `/usr/libexec/claude-desktop-ssh`.